System prompt and tool schemas together form the prefix that a code-based estimate of Claude API input cost examines. The review has three parts. It measures how large the system prompt and the schemas are, including how many tokens the schemas take. It looks for dynamic values interpolated into them, for example timestamps or request IDs. It also asks whether every request needs every tool that it sends.